Claude works inside Google Docs as part of the contract redlining workflow at Anthropic. The company's legal team configured it to comment with suggested edits in real time. As a result, a reviewer can ask directly in the document whether a piece of language meets the company's standard and get an immediate answer there.